**Does Anthropic keep the audio when I dictate to Claude?**

I've always assumed that a recording of my voice is stored with each chat. Is that what happens?

**Answer:** By default, no. When you use dictation in Claude for iOS or Claude for Android, your speech is converted to text, and Anthropic then deletes the audio recording. What remains is the prompt itself, which is saved as text in your chat history. So the words you dictated are kept in written form even though the recording is gone.

There is one opt-in exception to the default. On Free, Pro, Max, and Ultra plans, you can choose to share your dictation recordings with Anthropic to help improve dictation and voice mode, Claude's spoken conversation feature.